When the requests reaching a Claude API application vary widely and cannot be predicted, it is attractive to build one system, check that it performs reasonably well, and let it solve many different problems. The pattern that offers this is the agent: Claude with a goal and a set of tools, deciding its own steps. Expect trade-offs in exchange, because getting dependable, low-cost task completion is often more difficult with agents.